**I'm new to this. If I use the Tally plugin with Claude, I still have to write out every form question myself and it just formats them, right?**

No. According to the Tally plugin's listing in the Claude marketplace, the app writes the questions. You describe the form you need in plain English, and it generates what the listing calls "clear, well-structured questions you can use right away". The listing also claims that this takes you "from idea to ready-to-build form in seconds" while the workflow stays simple and efficient. So the input on your side is a plain-English description of the form, and the questions are the output.